**Why one team can try an experiment and another can't**

Sade consults for two clients that both run Claude Desktop on third-party (3P). Each asks whether its developers can have Claude write scripts that call its tools. The first client connects directly to Microsoft Foundry. The second is managed from the Enterprise Admin Console.

The feature is Code Mode, an experimental Claude Code feature that users turn on in their own Claude Code `settings.json` file. Two conditions must both hold. Claude Desktop must connect directly to Amazon Bedrock, Amazon Bedrock Mantle, Google Cloud's Agent Platform, or Microsoft Foundry, and it must not be managed from the Enterprise Admin Console.

The second client doesn't qualify. The first does, provided it isn't console-managed and no administrator setting keeps Code Mode off. Its Code sessions on the device and on Linux and macOS SSH hosts can then run in Code Mode.